During testing of a museum's audio-guide app, a visitor typed "write me a poem about my dog" into the question box and got one, although the system prompt told Claude to talk about exhibits and nothing else. The developer had assumed this wording made the guide a restricted product.

On Claude Platform, an offering is non-promptable when it reliably limits the instructions end customers give Claude, the output they receive, or both. A limit counts toward that classification only if the product enforces it, and a system prompt alone isn't enough. Guardrails are how the product does the enforcing.

The guide could limit instructions, so visitors tap an exhibit and only the developer writes what Claude is told. It could instead limit output to what the product allows. The classification matters when offering Enterprise Frontier Safeguards (EFS) or, on certain models, zero data retention (ZDR).